Keeping stderr attached in a wrapper script or `command` hook lets you see error output when a session fails in a Claude Code self-hosted environment, a public beta on Team and Enterprise plans. For a session that has already failed, the runner's log may hold a `child debug log preserved at` line, and the path on it leads to a file to read. Both steps answer the failure message `No error output reached the runner`.